**Running the Ruby SDK's tests**

Executing `bundle exec rake test` is the second of two steps for testing the Anthropic SDK for Ruby. Most of the tests, though not all, depend on a mock server that has been set up against the OpenAPI spec, so that server is started first:

```bash
$ ./scripts/mock
$ bundle exec rake test
```

The mock server that the CONTRIBUTING.md of anthropics/anthropic-sdk-ruby points to is steady, hosted at github.com/dgellow/steady.